**Interview questions for a Claude API developer, with scoring notes**

These four prompts test whether a candidate knows where the moving parts are in the Claude API's advanced features. Exact values can be looked up, so score the shape of the answer.

**1. "You are enabling Compaction. What do you verify?"**
A strong candidate says that a single trigger is not the whole picture, because Compaction can be set off in several ways, and mentions the trigger config used in setup. Full marks require two conditions: only certain models are supported, and beta headers are involved. Give extra credit for knowing that it works with streaming.

**2. "Context Editing cleared more than the team expected. Where do you look?"**
Context Editing is the feature that clears content from the context. The answer should go to its configuration, specifically the thresholds and the minimum-to-clear setting. A candidate who treats the clearing as beyond the developer's control has missed the point.

**3. "Can our product assume that a Message Thread stays usable forever?"**
The correct reply is no. Listen for both reasons: particular things bring a thread to an end, and rules govern its duration. A candidate who raises replay without prompting understands that it is one of the feature's working parts.

**4. "How do you get output that conforms to a schema?"**
Expect the name Structured Outputs and the parameter `output_config.format`. A deeper answer adds that enforcement relies on a grammar, which is compiled and then cached.

**Scoring.** Award one point for naming the right feature or setting and one for stating its conditions. A candidate who says "I would confirm the current list of supported models" earns the second point, while one who guesses at a list does not.